**Deciding whether an interface is safe to build on**

Priyanka leads a small platform team and is reviewing a colleague's proposal to automate tunnel management. Before approving it, she wants to know two things: how stable the interface is, and whether requests need anything special.

Anthropic's Tunnels API is in research preview. That status has a practical consequence: the API may change without a deprecation period. Priyanka cannot assume she will get a phase-out window before an endpoint behaves differently, so she notes that risk in her review.

The API also requires a beta header on requests:

```
anthropic-beta: mcp-tunnels-2026-06-22
```

The same conditions apply to each tunnel certificate endpoint, whether the team creates, gets, lists or archives a certificate. Her review therefore records both points together: send the `anthropic-beta: mcp-tunnels-2026-06-22` header, and treat the Tunnels API as a research preview that can change with no deprecation period.